After learning that history edits can invalidate earlier reasoning, a developer of a slide-generation agent froze every request field on the Claude API. Now he cannot raise the output limit for a long deck or move a cache marker, and he suspects he has been too strict.

He has. The preserved-thinking check, which some Claude models run, ties each thinking block to the conversation that produced it, and it concerns edits to `system`, `tools` and earlier messages. Four things are outside the check: `cache_control` markers, `effort`, `max_tokens` and `tool_choice`. Changing them does not fail it, so he can raise `max_tokens` for the long deck or reposition a breakpoint. Passing this check is a separate question from keeping the prompt cache, however. A change to top-level `effort` between requests should still be treated as starting the cache over.